Claude.ai, according to Anthropic's article "Build responsive web layouts" (October 10, 2025), accepts a description of a layout and returns working code with proper viewport meta tags, mobile-first CSS and semantic HTML structure, which the developer can adapt to a project. One sample request is "Build a navigation that collapses to hamburger menu under 768px". For a separate example, a product landing page, the article says the generated code includes comments explaining breakpoint choices and layout decisions.